**`/tags` with split-pane agent teams**

`/tags` sets usage tags in Claude Code. When you combine it with an agent team in split-pane mode, where each teammate session has its own pane, the choice of pane tool decides whether teammate usage gets tagged. Use tmux, which includes `tmux -CC` in iTerm2. Usage from teammates running in iTerm2 panes without tmux isn't tagged. Agent teams are an experimental Claude Code feature.